Batch extended output (beta) serves requests where Claude answers once and at great length. Its typical uses are book-length drafts, technical documentation, exhaustive data extraction, large code scaffolds and long reasoning chains. All of these are single-turn tasks whose answer may not fit in 128,000 tokens. The feature belongs to the Message Batches API alone, raises the `max_tokens` cap to 300,000 through the `output-300k-2026-03-24` header, and requires a model with a batches ceiling in the output limits table.